Department heads at a textbook publisher on Claude Enterprise get a digest that matches each employee's Claude spending to a team by email address and shows recent activity. This month, nobody matches a team and the activity part is empty, though the job reported success.

The digest reads the Claude Enterprise Analytics API, and its upgraded SDK sends API version `2026-10-21` by default. Two old fields are absent on that version, with no error. In per-user usage and cost reports, the email moved from `actor.email` to `actor.email_address`. Activity summaries moved from `summaries` to `data`. In Python, on parsed JSON:

```python
email = row["actor"]["email_address"]   # was row["actor"]["email"]
activity = response["data"]             # was response["summaries"]
```

These endpoints take a scoped key that the primary owner creates in claude.ai with the matching scopes, not an `sk-ant-admin` key.